**So if I know of a third-party trademark or license tied to part of my k12-teacher-skills contribution, I'm supposed to disclose it?**

Correct. Section 5 of the Individual Contributor License Agreement (CLA) v2.2 for Anthropic's k12-teacher-skills project contains two representations. First, you represent that each of your Contributions is your original creation. Second, you represent that your submissions include complete details of any third-party license or other restriction associated with any part of your Contributions, including but not limited to related patents and trademarks. That disclosure covers restrictions "of which you are personally aware." Submissions made on behalf of others are handled separately, in section 7 of the agreement.